Memory stores in Claude Managed Agents self-hosted sandboxes come with two kinds of exclusion. The first concerns the platform: they are not available on Claude Platform on AWS or on Claude Models on Google Cloud (Anthropic managed). The second concerns the worker, the process that executes tools in your sandbox: the `ant` CLI worker does not mount stores, and neither do the C#, Java, PHP, Ruby or Rust SDKs. That leaves the SDK worker in Python, TypeScript or Go.